**Why does one Entra ID user look like several different people?**

*We run self-hosted Claude Managed Agents with Microsoft Entra ID. I thought `sub` was a stable ID per person, but the same engineer is recorded as a different creator depending on which app she signs in from.*

With Entra ID, `sub` isn't the same across applications: a person gets a different value in each client application. Under the default configuration, the server therefore records that one person as several creators.

Tell the server to identify people by the `oid` claim. Add this line to the Entra ID entry under `auth.issuers` in the settings file:

```yaml
subject_claim: oid
```

This matters for the `developer` and `user` roles, which see and change only the resources that the caller created.